Code that already sends a content hash when updating memories (text documents in a Claude Managed Agents memory store, in beta) cannot reuse the same shape for deletion. The `precondition` object is reserved for UpdateMemory. A deletion request, `DELETE /v1/memory_stores/{memory_store_id}/memories/{memory_id}`, names its hash differently, and supplying one is optional. For this operation, DeleteMemory, the name to use is `expected_content_sha256`.